**If I give Claude a consulting case to practice on, don't I just get a summary of it back?**

No. When you upload the case and ask Claude to set up a practice scenario, it builds a complete practice environment with two parts.

One part is a spreadsheet model that holds the data extracted from your case along with analytical frameworks. The other is structured guidance that tells you what to analyze and how to approach your recommendation. You work in the model, using the guidance for direction, and develop your own point of view on the case before writing it up.